**Pointing Claude at a specific tool**

Reformatting a document means editing it, and the instructions sent to Claude can spell out which tool to use for the edit. One example is the sentence "Use the 'edit_document' tool to edit the document", placed inside instructions for converting a document to Markdown. Those instructions are the MCP server prompt "format". Anyone writing prompts for an MCP server should think through how they fit with that server's tools and resources.